A teaching assistant reviews student code through a session on her desktop, checking in from a browser in the library. She wants the focus view for this one session but worries about overwriting the preference she saved earlier.

Her browser is connected by Remote Control, which drives a local Claude Code session from claude.ai/code or the Claude mobile app. From v2.1.281, `/focus` works from mobile and web. She can pass `on` or `off` as an argument, or run it with no argument to toggle the focus view:

```text
/focus on
/focus off
/focus
```

Her saved preference is safe. Both forms, with an argument and without, apply to the current session only and leave the saved selection unchanged.